A bookkeeper publishes short articles for restaurant owners on her firm's site. One older article still draws many readers, and she is deciding whether to write more thin pieces or go deeper on fewer topics.

The `content-creation` skill in Anthropic's marketing plugin, from the knowledge-work-plugins GitHub repository, has guidance under the heading Content-SEO Integration, which concerns writing content with search engines in mind. It advises aiming for comprehensive coverage of a topic, and gives the reason that "search engines reward depth". It also advises answering related questions, and suggests checking "People Also Ask" for ideas. Finally, it says to update and refresh high-performing content regularly.

On that advice, the bookkeeper would cover each topic fully, look at "People Also Ask" for neighboring questions to answer in the article, and return regularly to refresh the older piece that performs well.